# Questions and answers: getting more out of Claude's context window

**Can I make the context window bigger?**
No. The context window, meaning the amount of information Claude can work with in a single chat, has a fixed size for your plan that you can't increase. What you can do is use the space, and your usage limits, more efficiently. Six strategies help: use projects, keep project instructions short, remove project files you no longer use, turn thinking off, lower the effort level, and turn off tools you don't need.

**When should thinking be off?**
Turn it off whenever you don't need Claude's enhanced reasoning, provided the model you're using offers a thinking toggle.

**What about Claude Opus 5.5 or Sonnet 5.5?**
Thinking is always on for these two models, so it can't be switched off. Pick a lower effort level instead.

**Why does the effort level matter?**
Higher effort uses more tokens. For routine tasks that don't need Claude's most thorough responses, a lower level conserves both context space and usage.

**Doesn't automatic context management make all this unnecessary?**
Not completely. Automatic context management summarizes earlier messages as a conversation approaches the context window limit, and it is available only when code execution is enabled. Even with it active, rare edge cases may still encounter context limits. A very large first message is one example.